When a shopping or merchant agent built on Anthropic's anthropics/commerce-agents reference packages needs to hand a piece of work to a second model call, the architecture offers exactly one form for it. The commerce-architecture skill of the commerce-builder Claude Code plugin puts it this way: "A second model call takes one shape". That shape is the delegate, implemented as `DelegateExtension` in the file `commerce_common/delegation.py`.